**Claude Platform on AWS**

Claude Platform on AWS serves the first-party Anthropic API on AWS infrastructure, at `aws-external-anthropic.<region>.api.aws`. Model IDs are the first-party ones, `anthropic-beta` headers are honored as sent, and `count_tokens` is served. As a result, none of the Bedrock-specific translation applies to it. The Claude apps gateway can use it as an upstream through the `anthropicAws` provider, which requires Claude Code v2.1.198 or later.